A developer new to screen-control agents wants to read, word for word, how the mouse-and-keyboard tool is described to the model, and then change that wording. The computer-use-best-practices demo in anthropics/claude-quickstarts is built for this. By default it defines every tool explicitly.

The `computer` tool's name, description and JSON schema all live in `computer_use/tools/computer.py`. She can open that file and edit exactly what the model sees, with no server-side defaults in the way. The README calls this "the point of a reference implementation."

There is a cost to weigh. An explicitly defined tool gives up the API's computer-use-specific safety classifier coverage, because those classifiers run only when the request declares the Anthropic-defined computer tool. If she wants them, she can set `cfg.use_hosted_computer_tool = True`, which changes how `computer` is declared.